After asking Claude aloud for a presentation, a document or a spreadsheet update, a user finds the completed work in the chat where the conversation is happening and opens it there. Word of the results comes from Claude while the conversation is still going. Anthropic describes this flow for the beta that lets people give Claude tasks in voice mode, announced December 11, 2026.